**I have a bookmarked Claude Console link. Safe to use it for EFS setup on my Google Cloud project?**

Only after you've entered through Google Cloud. A Claude Console link opens in whichever Anthropic organization your browser is signed in to, which may be the wrong one. For Enterprise Frontier Safeguards (EFS, in beta) on Claude Models on Google Cloud (Anthropic managed), start like this:

1. Go to Claude Platform in the Google Cloud console and select your project.
2. Select **Anthropic managed**.
3. Click **Open Claude Console**.

Then verify under **Settings** > **Organization**. The **Google Cloud project number** row must show your project's number, not its ID. If that row is missing, you're probably in another organization.